A product analyst named Wen has a Google Sheets workbook with several tabs. Claude answers questions about most of them, but says it can't read the tab showing live order data from the company's warehouse.

That tab is a Connected Sheet, a tab backed by live BigQuery data. Claude for Google Workspace, which is in beta for Pro, Max, Ultra, Team, and Enterprise plans, cannot read or edit Connected Sheets tabs. The way around it is to pull the rows into an ordinary tab. Wen uses Data, Data connectors, Extract to copy the rows into a regular tab, then asks Claude again, this time pointing it at the new tab.